Claude Code's Bash sandbox on macOS, Linux and WSL changed how it treats symlinks in version 2.1.323 (November 12, 2026). It began ignoring write access granted through a symlink in a writable folder when that symlink leads elsewhere or leads to a missing path. To give sandboxed commands write access to such a location, grant the real path instead of the link.